`traces/traces.jsonl` is the trace file in the support-desk example of Anthropic's single-agent-loop-kit. It holds 200 production traces, all of them synthetic. The file is laid out with one line per subagent call. The traces belong to a support desk for Tamberwick Home, an invented company, whose starting system is a router plus six subagents.